**Q: I keep my Claude API tool descriptions to three or four words, since the schema already says everything. Is there anything else worth tuning?**

Start with those descriptions. An extremely detailed `description` matters more to tool performance than any other factor. It should explain what the tool does, when it should and shouldn't be used, what each parameter means and how it changes the tool's behavior, and any important caveats or limitations.

This `description` for a `get_stock_price` tool shows the level of detail to aim for:

```
Retrieves the current stock price for a given ticker symbol. The ticker symbol must be a valid symbol for a publicly traded company on a major US stock exchange like NYSE or NASDAQ. The tool will return the latest trade price in USD. It should be used when the user asks about the current or most recent price of a specific stock. It will not provide any other information about the stock or company.
```